Meta Ads Skills - Automations.app, a Claude marketplace plugin made by Automations.app, spreads its twelve AI agent skills across several areas of Meta advertising. According to its listing, the skills cover Business Portfolio, Facebook and Instagram placements, creative QA (quality assurance), Meta Pixel and Conversions API, catalog ads, lead quality, attribution, and experiments.